**Which Claude Code version first worked with skills**

Someone tracing when Claude Code began to handle skills should look to mid-October 2025. The release in question came out on October 16, 2025, one day after version 2.0.19, and carried the number 2.0.20. Its only listed change was the addition of support for Claude Skills, so 2.0.20 marks the point at which Claude Skills entered Claude Code.